**Q: I paired our Slack workspace with Claude Tag, but mentioning Claude just gets "Claude isn't on in this channel yet." Do I have to pair each channel separately?**

No, pairing covers the whole Slack workspace. What's missing is the launch. Claude doesn't answer mentions in Slack until the Launch Claude Tag step is finished, and any mention before then gets a notice beginning with the words you saw.

An Owner of your Claude organization (Team or Enterprise plan) can return to `claude.ai/admin-settings/claude-tag`, click **Resume setup**, and complete the launch step, which adds Claude to channels and turns Claude Tag on. After launch, people can tag Claude in any channel it has joined, unless you limit Claude Tag to specific channels.